**`pause_turn` plus a late result: valid but risky**

`pause_turn` responses on the Claude Messages API don't cause a rejection when a late async result is attached, so no error reports the mistake. The late result is the follow-up `tool_result` for a call first answered as `"running"`. The risk lies in how it is read. A model that supports async tools, such as `claude-opus-5-6`, might take it for text inside the output of the pending server tool or MCP connector call, tell the user, and wait. Sending it after the next unpaused response is the recommended order.